**Showing the user what a Claude agent concluded (Python)**

Once the tool calls are finished, the user needs a readable reply, such as a confirmation from `claude-opus-5-6` that a weekly standup is set up for the next 4 Mondays at 9am. That message sits in the most recent Claude API response, the one whose `stop_reason` is no longer `"tool_use"` and so ended the tool-running loop. Since `response.content` is an array of blocks, Python SDK code locates the entry of type `"text"`, stores it as `final_text`, and reads the string from `final_text.text`.

```python
# Placed after the while response.stop_reason == "tool_use": loop
final_text = next(block for block in response.content if block.type == "text")
answer = final_text.text
print(answer)
```